**Getting a recommendation and a short Slack post from Claude Cowork**

An ad analysis that stops at a table leaves the team without a next step, and a long Slack message may go unread. Prompt wording in Claude Cowork addresses both problems. To steer the recap toward a recommendation, the prompt asks "what worked, what didn't, and what we change." To hold the digest to a readable size, it sets a length limit with the words "top three movers."